`python scripts/build_wheel.py` builds wheels (Python package files) of the Claude Agent SDK for Python on a local machine, with the Claude Code CLI bundled inside. The build dependencies, `build` and `twine`, are installed first with pip. Passing `--help` to the script shows all of its options.

```bash
pip install build twine
python scripts/build_wheel.py
python scripts/build_wheel.py --help
```